`still loading` and `couldn't verify your sign-in with Anthropic yet` are causes Claude Code can show when a session is waiting on organization settings that must load first. In both cases, let the dialog retry or run the command again. If the sign-in message keeps coming back, sign in again from the shell:

```bash
claude auth login
```